Designing a semester course on working with AI, a university lecturer had drafted his own list of "good habits" from blog posts, but he wanted a structure with named authors that he could cite in the syllabus.

The model behind Anthropic's AI Fluency Index (February 2026) fits. To put numbers on AI fluency, the Index relies on the 4D AI Fluency Framework, which Professors Rick Dakan and Joseph Feller developed in collaboration with Anthropic. That framework helps define 24 specific behaviors that Anthropic takes to exemplify safe and effective human-AI collaboration. In his syllabus, the lecturer can attribute the framework to Dakan and Feller working with Anthropic, give the count as 24 behaviors, and describe the Index as the study that used it to quantify fluency in Claude.ai conversations.